Running a check, meaning a review of agent sessions for risky acts, is open to the `developer`, `user` and `admin` roles in risk detection for self-hosted Claude Managed Agents. Four other actions are restricted. Choosing which agents get checked, viewing a check's cost, dismissing a flagged session, and switching the feature on or off all require the `admin` role.